A DevOps team built an agent that runs shell commands to diagnose failing builds. Requests are larger than expected before any command runs, and they swell after the agent prints a log file.

Both effects come from the bash tool on the Claude API. Its definition adds a fixed number of input tokens: 325 on Claude 4.7 and later models and Claude Mythos Preview, and 244 on Claude 4.6 and earlier models. That sits on top of the per-model tool use system prompt, which applies whenever any tool is present. On Claude Opus 4.8 with `tool_choice` set to `auto`, the two total 325 + 290 = 615 tokens.

The growth afterwards is variable. Command outputs on stdout and stderr, error messages and large file contents all consume further tokens, so printing a whole build log costs more than printing its last few lines.